**Which Claude Code telemetry event gives me cost per API call?**

That is `claude_code.api_request`, an OpenTelemetry event (`event.name` is `"api_request"`) that Claude Code logs for API responses. Cost is an estimate and comes in two forms: `cost_usd` in US dollars, and `cost_usd_micros`, an integer counting millionths of a US dollar. The event also names the `model` used, for example "claude-sonnet-5", and gives the request duration in milliseconds as `duration_ms`.

Two identifiers help with lookups. `request_id` is the API request ID, such as `"req_011..."`. When present, `client_request_id` is a UUID generated by the client and sent in the `x-client-request-id` request header.